**Q: How do I say which Claude model a request should use in the Anthropic SDK for Java? Is that something I set when creating the client?**

You can choose the model on the request's parameters. The SDK has a `Model` class, imported as `com.anthropic.models.messages.Model`, whose constants name models. Pass one of them, for example `Model.CLAUDE_OPUS_5_6`, to the `.model(...)` method of the `MessageCreateParams` builder:

```java
MessageCreateParams params = MessageCreateParams.builder()
    .maxTokens(1024L)
    .addUserMessage("Hello, Claude")
    .model(Model.CLAUDE_OPUS_5_6)
    .build();
```

The finished `params` object carries the model choice along with the prompt and the token limit, and it is the object that you hand to the client when you send the request to the Claude API.